Lena trains staff at a logistics company on using Claude, and one question keeps coming back to her: "Claude would do this well if it could see the page I'm looking at. What do I use?" People send her screenshots of scheduling tools, supplier sites and internal trackers.

She can give them a single rule. Whenever the context someone wants to hand to Claude lives on the web, Claude in Chrome is the answer, above all when it sits in a browser-based tool with no connector. Claude in Chrome lets Claude read those pages and act on them. To start, a colleague picks one such task, opens Claude Cowork, describes it, and lets Claude work in Chrome. Lena adds two cautions: they must sign in to the tool themselves, and they should be deliberate about what they give Claude access to.